**Wrong semester, already underway**

A university timetabling tool asks its agent to check room clashes. Moments later the developer suspects that the agent launched a large background job against last semester's courses, and nobody had agreed to that.

In Claude Managed Agents (beta), such a job is a workflow run: one execution of a program that the agent wrote to run many agents. The session's event stream shows what was launched. As a run starts, the `workflow_run.created` event gives its name, description, and phases, so the developer can read whether the job mentions the wrong semester.

Stopping works through the agent. The developer sends the session's agent a request such as "Stop the room-clash run that just started." Asking the agent is the way to stop any workflow run, whether it was approved or not. Since runs start without an approval step, surfacing `workflow_run.created` in the tool helps staff notice early.